**Found an Idira SWA federation rule in our org with only `subject_prefix` under `match`. Is the audience going unchecked?**

It's still checked. A Workload Identity Federation rule that leaves out `audience` continues to look for `https://api.anthropic.com` in the JWT-SVID, the short-lived identity token that Idira Secure Workload Access (SWA) issues to the workload. So the workload needs to request that audience, through `jwt_audience` in spiffe-helper's `helper.conf` or through its token provider. You can also state the value explicitly in the rule:

```json
"match": {
  "subject_prefix": "spiffe://prod.example.com/k8s-nodegroup/ns/my-namespace/sa/my-service-account",
  "audience": "https://api.anthropic.com"
}
```

Have the workload request only the Anthropic audience, since another service listed on the same JWT-SVID could present it to Anthropic.